When a Claude Code plugin's README never shows how to install the plugin from a marketplace, validation can still end in `Validation passed`, but the output proposes a line such as `/plugin install deploy-helper --marketplace acme/tools`. That form installs in one step on Claude Code 2.1.275 or later. The proposal appears in the `Advice` block of `claude plugin validate`, which requires v2.1.295 or later and isn't treated as an error or a warning, so it has no effect on the verdict.